**Checklist: which connection opens which command in Anthropic's Small Business plugin**

Commands in Anthropic's Small Business plugin chain skills together and take on those skills' requirements for connectors, the links to outside tools. Whether a command can start depends on its lead skill's requirement, and optional legs degrade per skill. This list sorts eight commands by what the owner has connected.

**A ledger is connected** (MYOB, NetSuite, QuickBooks, Xero, or Zoho Books)
- `/close-month` can start.
- `/tax-prep` can start, though the tax math runs only when the business is in the US.
- `/plan-payroll` can start, and its timesheet leg relies on Gusto or QuickBooks Payroll.
- `/pay-the-bills` can start only when Mail, either Gmail or Microsoft 365, is connected too.

**HubSpot is connected**
- `/call-list` can start. Email context comes from Mail (Gmail or Microsoft 365), the calendar blocks come from Google Calendar, and company fit comes from Apollo or Clay, which is metered and asked about once.
- `/grow-pipeline` still needs Apollo or Clay.
- `/marketing-monday` can start. PayPal or Shopify alone would also be enough, and TikTok Ads brings in the paid-spend layer.

**A CRM, payments connector or storefront is connected**
- `/reactivate` can start with any one of the three. The payments connectors are PayPal, Square and Stripe, and the storefronts are Shopify and Square. Invoice and service history arrive when a ledger and a support desk are added.

Apollo and Clay play two roles in this list. One of them is part of the starting requirement for `/grow-pipeline`, while for `/call-list` either is an addition. A ledger likewise is needed to start four commands and only adds history to `/reactivate`.